Putting a readable label on a file, project document or artifact activity takes a second request in the Claude Compliance API. Take the item's ID from the activity (`claude_file_*`, `claude_proj_doc_*` or `claude_artifact_version_*`) and call the metadata endpoint for that item, authenticating with a Compliance Access Key scoped for `read:compliance_user_data`. Deleted items cannot be resolved, and neither can activities without one of those IDs. The second request is needed because, as of September 24, 2026, the Activity Feed leaves `filename` and `title` omitted, `null` or blank on these activities, older ones too.